# How to connect Claude for Outlook through your own Entra application

Claude for Outlook, an add-in for Pro, Max, Team, and Enterprise plans, reads mail and calendar data through Microsoft Graph. If your policy forbids consent to a third-party multi-tenant application, register a single-tenant one. The data flow is identical, and the Graph token still stays in the user's Outlook client. What differs is that approval and Conditional Access policy live entirely under an application you own.

1. **Register.** In the Microsoft Entra admin center, create a registration under App registrations and choose "Accounts in this organizational directory only".
2. **Configure authentication.** Under Authentication, add a Single-page application platform with redirect URI `brk-multihub://pivot.claude.ai`. In Advanced settings, set "Allow public client flows" to Yes.
3. **Add permissions.** Under API permissions, add the Microsoft Graph delegated permissions `Mail.ReadWrite`, `Calendars.Read`, `User.Read`, and `offline_access`. Select "Grant admin consent" for your tenant.
4. **Edit the manifest.** Copy the client ID from the Overview page and open the manifest, the XML file that deploys the add-in, in a text editor. Append `&amp;graph_client_id=YOUR_CLIENT_ID` inside the quotation marks to every URL starting with `https://pivot.claude.ai/?m=`. Leave `resid` references, icon URLs, and support URLs alone.
5. **Deploy.** Save the file, then upload and deploy it.

An edited line looks like this, though your version number can differ:

```xml
<bt:Url id="Taskpane.Url" DefaultValue="https://pivot.claude.ai/?m=outlook-1.0.0.5&amp;graph_client_id=YOUR_CLIENT_ID"/>
```

Type `&amp;` exactly, since XML does not allow `&` on its own. Skip the admin consent link for Anthropic's application. Users see no Microsoft permissions prompt, because your tenant has already consented to your application.